**Slow MCP tool calls in Claude Code**

A long MCP tool call stopped tying up a Claude Code session as of July 17, 2026. Version 2.1.212 automatically shifted any such call into the background once it passed 2 minutes, leaving the session available for other work. Users who wanted another threshold, or who wanted no automatic backgrounding at all, were given `CLAUDE_CODE_MCP_AUTO_BACKGROUND_MS` for both purposes.